The `srvtoolu_` prefix on an `id` marks a Claude API tool call as a server tool call, one Anthropic executes, as opposed to a client tool call. Its result block, such as `web_search_tool_result` for web search, points back to the call through `tool_use_id` and follows in the same assistant turn. One exception affects timing: if Claude calls a client tool at the same time, the response shows the `server_tool_use` block without its result.